**What "promptable" means on Claude Platform**

"Promptable" and "non-promptable" are the two labels that Claude Platform applies to something you build on Claude and provide to your own customers, who are called end customers. The promptable label means that end customers give Claude open-ended instructions and receive open-ended output. The non-promptable label means that the offering reliably limits the instructions, the output, or both. One reliably limited side is enough for the second label, while the first requires both sides to be open.